A travel-itinerary startup already has an eval script that labels cases `case_id` and records timing as `seconds`. The developer wants to feed its output to the report of the `/claude-api hillclimb` workflow, which improves Claude-powered apps round by round, and wonders what to rename.

`case_id` can stay: in `results.jsonl`, `prompt_id` may also be spelled `id` or `case_id`. Performance keys are read by exact name, so the timing should be written as `latency_s`. A full row looks like this:

```json
{ "prompt_id": "case_17", "rep": 0, "prompt": "...full prompt text...",
  "tags": ["topic-a", "hard"],
  "grade": {"pass": 1, "quality": 7.2, "verbosity": 3.0},
  "explanation": {"quality": "Cites two sources; balanced."},
  "model": "claude-opus-5-6",
  "latency_s": 12.4,
  "tool_calls": 2, "web_searches": 1,
  "usage": {"input_tokens": 1200, "output_tokens": 480} }
```

`prompt` takes the full prompt text, because the report shows it. Order matters in `tags`: `tags[0]` is the primary grouping key, so grouping by destination means listing the destination first.